To get Claude's help answering a GitHub issue in the Claude Cookbooks project, a user supplies the issue number to a command kept in the repository itself. Claude then examines that issue and assists in writing a reply that follows the project's community guidelines. The number reaches the command through the `$ARGUMENTS` placeholder. This command, described as "Review and respond to a GitHub issue", is defined in anthropics/claude-cookbooks at the path `.claude/commands/review-issue.md`.